Rosa supervises first shift at a stamping plant. Each morning she opens the same handful of exported spreadsheets and copies numbers into a report, and she often finishes minutes before the meeting starts. She wants the report already waiting when she arrives.

The morning-plant-pulse skill in the Claude for Manufacturing plugin, found in the anthropics/claude-plugins-official repository, is built for this. It runs an overnight chain of steps, which the skill calls Chain 3:

```
data-consolidate → daily-production-report → publish
```

The first step joins the exports, the second computes the report, and the third publishes a dashboard. The page is rebuilt overnight so that it exists before the morning meeting. According to the skill, a supervisor otherwise spends sixty to ninety minutes assembling the report by hand from the same four or five exports.